**I've used Claude Code with a local-scope MCP server for a while and want to promote it to another scope. Can I just flip the scope on the existing entry?**

A Model Context Protocol (MCP) server's scope, which sets who gets the server and in which projects, is fixed when you add it in Claude Code. Changing it takes two steps: remove the entry, then add it again at the new scope. For a server named `claude-code-docs` moving from `local` to `user`:

```bash
claude mcp remove claude-code-docs --scope local
claude mcp add --scope user --transport http claude-code-docs https://code.claude.com/docs/mcp
```

Removing the old entry first leaves the server with only one definition. If the local entry is already gone, skip the first command. To share with teammates instead, use `--scope project` in the second.